# Five mistaken assumptions about self-hosted Claude Managed Agents

**"With web tools disabled, nothing gets fetched from the internet."** Images and documents sent by URL fall outside the server's web and MCP settings. The Claude API can load them from any site even when web tools are off. Because a URL can carry data to the site named in it, inspect URLs in untrusted messages before passing them to a session.

**"Blocking URL images affects only my server."** The control for turning off images and PDFs by URL sits in the Claude Console and belongs to an organization admin. It must be set in the organization that holds the server's Developer API key, and all applications in that organization come under it.

**"Once a credential is deleted, its secret can't come back."** That depends on the secret manager. AWS Secrets Manager and Azure Key Vault both let you recover a deleted secret up to the end of its recovery period, so a vault secret can remain after archiving or deletion.

**"Memory stores sync without any work on my side."** On your server, the workers that you run do the syncing. They need the same preparation as workers that handle memory stores in self-hosted sandboxes.

**"Async tools mean that the agent writes a script, on any provider."** A self-hosted agent with async tools calls each tool directly, with no script. Two setups call for leaving async tools out when you create sessions: a model gateway, and Amazon Bedrock in AWS GovCloud.